**Setup's done, I think. What's a quick way to prove Claude Tag is wired up properly?**

Run one test task that touches a connected tool. In Slack, ask Claude Tag (Claude working in your team's channels with its own accounts in your tools) to file a ticket or create a draft document.

Then go to that tool and open its own audit log. The check passes when the action appears there under Claude Tag's account. This test is the last item on the day-one checklist, after you've paired the workspace, connected tools, funded usage, decided who can use it, bound the pilot channel's access and written its instructions.